**Before I escalate a Zoom SDK bug to Zoom, what should I put in the ticket?**

Four things, according to the SDK logs and troubleshooting reference in the partner-built Zoom plugin for Claude, which lives in the anthropics/knowledge-work-plugins repository on GitHub:

1. The version of the SDK you are running.
2. Your SDK log files, attached to the request.
3. A description of the steps that reproduce the problem.
4. Any error codes you received.

On the fourth item the reference adds a warning: check whether a code of 0 actually means success. Its error code table lists 0 as "Success (NOT error!)" on all platforms, so a 0 may not point to a failure at all.